**Writing down call order and an expiry time**

Aiko runs the backend for a vacation site whose fare quotes go stale after ten minutes. She wants the AI model using her server to search first, book afterwards, and know about the time limit. She has been sketching a nested object of rules and isn't sure what format is expected.

No such structure is needed. In Model Context Protocol (MCP) version 2026-07-28, a server's `instructions`, returned in its `server/discover` result, are a plain string:

```json
{
  "instructions": "Call searchFlights and searchHotels before bookVacation. Search results expire after 10 minutes."
}
```

The first sentence gives the tool order and the second gives the time limit. The AI application can add the string to the model's context, but the model may not see it or may not follow it. Aiko's `bookVacation` code should itself refuse search results older than 10 minutes.